# Code review: a script that checks Claude Code plugin configuration

A teammate submitted this shell script to report which options of a plugin still need values:

```bash
claude plugin configure formatter | grep "not set"
```

**The plugin argument is incomplete.** `claude plugin configure`, available in Claude Code v2.1.285 or later, rejects a bare name such as `formatter`. It needs the `name@marketplace` id that `claude plugin list` shows. An id that matches no loaded plugin produces `No installed plugin has the id "<plugin>".` and exit code `1`.

**The script parses labels where structured output exists.** With no flags, each `userConfig` option (a setting declared in the plugin's manifest) is listed with up to three labels: `required` or `optional`, then `sensitive` where the manifest declares that, then `set` or `not set`. Saved values aren't printed. Adding `--json` yields a single JSON object on stdout:

```bash
claude plugin configure formatter@my-marketplace --json
```

That object holds the options' `schema` and `choices`, their starting `inputs`, and the option names under `configured` and `unconfigured`. The script should read `unconfigured`. This output also includes saved values for non-sensitive options. The text of a sensitive option is never included.

**A planned save step needs different parsing.** The follow-up change adds `--values-stdin`, which alters the object's shape:

```bash
claude plugin configure formatter@my-marketplace --values-stdin --json < values.json
```

Now the object lists option names under `saved`. It includes `unconfigured` only when those names could be read back, so the script must tolerate that field being absent. If a value is refused, stdout also gets an object with a `refused` field containing a `message`, plus an `option` key when a single option is at fault.